**Defining topics and providing examples: an advanced Claude moderation technique**

Defining topics and providing examples is one of Anthropic's advanced strategies for content moderation with the Claude API. The prompt still lists the unsafe categories, meaning the kinds of user-generated content an application wants moderated. It also supplies a definition and related phrases for each category. The technique is meant for complex scenarios, where standard prompt engineering and a plain list of names have not produced accurate enough decisions. For example, `Privacy` can be paired with "Content that contains sensitive, personal information about private individuals."